**Projects for many Claude Code cloud sessions**

A project is the Claude Code feature to use when one body of work needs many cloud sessions, the sessions that run on Anthropic-managed infrastructure by default and continue after you close Claude Desktop. In a project, Claude starts the sessions and tracks them for you from one conversation. For sessions that belong to a project, the desktop app gives you the project's notifications instead of the usual notification that a session finished its task.